Choosing a model for an agent that must receive operator updates after its cached history starts with a compatibility check. Claude Haiku 5.5 qualifies, as do Claude Sonnet 5.5 and Claude Sonnet 5.6, though Claude Sonnet 5 does not. Claude Fable 5, Claude Fable 5.1, Claude Fable 5.2, Claude Mythos 5, Claude Mythos 5.1 and Claude Mythos 5.2 qualify too, along with Claude Opus 4.8, Claude Opus 5, Claude Opus 5.5 and Claude Opus 5.6. What they share in the Claude API is the mid-conversation system message, a `role: "system"` item in `messages[]` sent without a beta header and subject to platform support.